Tomás, a platform administrator at a game studio, had planned to hand one provider key to every artist and engineer and change it every few months. He also assumed that logging in to Claude would be enough to reach the studio's model provider.

In the Enterprise Admin Console, which hosts Claude Desktop 3P configuration, these are two separate steps: users authenticate to the inference provider apart from their Claude sign-in. Tomás sets the method in the **Credential kind** field at **Organization settings > Desktop 3P > Connection**, then clicks **Save changes**.

He should pick an interactive sign-in wherever the provider offers one, which leaves no shared credential to distribute or rotate. Users then sign in to the provider or gateway when the app asks. The console has no field for API keys, bearer tokens, or passwords.